**What a team commits to share a Python MCP server in Claude Code**

To share a stdio MCP server while keeping its API key private, a team records the start command, a relative path to the server's file, and only the name of the variable that holds the key. Here `uvx` runs version 2.4.0 of the MCP Python SDK, and `path/to/server.py` stands for the relative path:

```json
{
  "mcpServers": {
    "rooms": {
      "type": "stdio",
      "command": "uvx",
      "args": ["--from", "mcp[cli]==2.4.0", "mcp", "run", "path/to/server.py"],
      "env": { "ROOMS_API_KEY": "${ROOMS_API_KEY}" }
    }
  }
}
```

This JSON belongs in `.mcp.json`, in the project's root folder.